Reading a long history of a Claude Managed Agents memory store on Amazon Bedrock takes several requests, because the beta List Memory Versions endpoint splits results into pages that run from the most recent version to older ones. After processing the versions in `data`, a client checks for a cursor. A `null` cursor means the listing is finished; a `page_...` string means more versions follow. That opaque string arrives in the response field `next_page` and goes out in the next request's `page` query parameter.

```json
{
  "data": [],
  "next_page": null
}
```